Sandbox files in Claude Tag, meaning files that exist only on the temporary computer where Claude runs commands for a Slack thread, do not survive idle periods. Claude recreates them if asked. Three things do survive: the conversation and its context, for as long as the session is kept; channel memory, the notes Claude keeps for a channel; and work that was pushed, posted, or opened as a pull request, which lives in the external system. On long tasks, ask Claude to push branches and post drafts as it goes.